Claude's stopping conditions are three checks made after each generated token when it answers a request through Google Cloud's Vertex AI. The first, max tokens reached, asks whether output has hit the limit the developer specified. The second, natural ending, asks whether Claude produced an end-of-sequence token, a non-visible signal of completion. The third, stop sequence, asks whether Claude encountered a predefined stop phrase.